**What to hand to the person creating the Cloud KMS key**

When a colleague creates the Google Cloud KMS key for an organization's customer-managed encryption keys (CMEK) in Claude, that colleague needs one identifier from the Claude side. In claude.ai, it appears under **Organization settings** on the **Organization and access** page. In the Claude Console, it appears on the Organization page in settings. The form to pass along is the bare UUID, leaving off `org_`. This value is the Anthropic organization ID.